Fatima is moving her team's security requirements out of the main Claude Code instruction file into a file of their own. She fears that separated guidance will load late or count for less, and she also has a `mobile/` subdirectory that carries its own guidance.

Rules are markdown instruction files kept in `.claude/rules/`. A rule that has no `paths` frontmatter, the YAML field that limits a rule to matching files, is loaded at launch with the same priority as `.claude/CLAUDE.md`, the main project instructions. Her new `.claude/rules/security.md` therefore loses nothing, provided she leaves `paths` out.

The subdirectory behaves differently. Files in `mobile/.claude/rules/` load on demand, just as that subdirectory's CLAUDE.md does: a subdirectory's CLAUDE.md arrives once Claude reads, writes, or edits another file there. Requirements needed from the first prompt belong in the project-level folder.